When a Claude API response asks for several tools, the application replies to every `tool_use` block and returns the replies together in a single user message. Failures get a reply as well: for a file that doesn't exist, the message text goes in `content` alongside `"is_error": True`. Each reply points to its call by copying `block.id` into `tool_use_id`. These replies are `tool_result` blocks. A successful read in Python, with `FILES` mapping paths to file text and `path` taken from the call's input:

```python
tool_results.append(
    {"type": "tool_result", "tool_use_id": block.id, "content": FILES[path]}
)
messages.append({"role": "user", "content": tool_results})
```